Turning an employee's natural-language question into insights and visualizations takes 15+ specialized agents in one deployment that Anthropic describes in its enterprise AI transformation guide for retail. There are agents for calculations, for product master data and for geography master data, alongside semantic API agents and data retrieval systems. Claude coordinates them as main orchestrator, and the system belongs to the beauty company L'Oréal.